**I can't find the `execute` argument types for my desktop class in `@anthropic-ai/sdk/helpers/beta/toolsets`. Wrong module?**

Import them from `@anthropic-ai/sdk/resources/beta`. In the Claude TypeScript SDK (computer toolset, beta), an `execute` override on a `BetaAbstractComputerToolset20260801` subclass types `name` as `BetaComputerMemberName` and `input` as `BetaComputerMemberInput`. The base class comes from the helpers module, and these two types come from the resources module:

```typescript
import { BetaAbstractComputerToolset20260801 } from "@anthropic-ai/sdk/helpers/beta/toolsets";
import type {
  BetaComputerMemberInput,
  BetaComputerMemberName
} from "@anthropic-ai/sdk/resources/beta";
```

An `execute` override also counts as implementing `type`, `key`, and `hold_key`. The constructor therefore raises a configuration error unless you pass a `confirm` callable or turn those tools off with `configs`.